**Reading and saving component data from an action or listener**

When backend code in the email agent demo (anthropics/claude-agent-sdk-demos) needs to change the data that a custom UI component displays, it loads the stored state by ID, changes it and writes it back. Actions and listeners both do this through their context object. In this TypeScript action handler body, `MyState` has the fields `items` and `count`:

```typescript
const stateId = 'my_state';
let state = await context.uiState.get<MyState>(stateId);
if (!state) {
  state = { items: [], count: 0 };
}
state.count++;
await context.uiState.set(stateId, state);
```

The read is `context.uiState.get<MyState>(stateId)`, and the write is `context.uiState.set`.